**When do I pick the bucket and key for EFS on the AWS or Google Cloud offerings? Is it something set for the whole company?**

You pick them during setup, and the setup is done for a workspace. On Claude Platform on AWS and on Claude Models on Google Cloud (Anthropic managed), you turn on Enterprise Frontier Safeguards (EFS, in beta) for a workspace, and choosing that workspace's storage and key is part of the same process.

The storage is customer-owned, meaning a bucket in your own cloud account, and the key is the encryption key that you create there to encrypt the bucket.